**Lecture notes: prompt caches belong to models, and what that means after a refusal**

Prompt caching on the Claude Messages API stores a conversation or system prompt so that later requests read it instead of writing it again. Writes to the cache cost more than reads from it. Each model also keeps a separate cache, so tokens cached by one model aren't in the cache of another.

That separation matters when a request is refused and the application tries a second model. The second model has to write the conversation into its own cache, and the developer pays for caching a second time. An application with long cached conversations or long system prompts has the most to lose.

Fallback credit, a beta feature, addresses this with a token. The refusal hands the token back, the retry presents it, and billing treats the conversation as though it had been on the second model from the start.

The discount has a defined scope. It covers the part that the first model read from its cache, which the retry pays for at the read price. The refusal is billed as usual, and so is every other token in the retry.

As an illustration, take 100,000 cached tokens and a fallback model whose input price is $5 USD per million tokens:

| Retry | Cost of those 100,000 tokens |
|---|---|
| No token | $0.625 USD |
| With token | $0.05 USD |

These figures belong to this example only, since the price of a cache read differs from model to model.

Lower cost is one of two things that the token provides. It can also let the second model pick up a partial answer and finish it, so the response doesn't have to start over.